**Q: We ran a Claude project for three weeks and forgot to tag it. If I add the cost code today, the earlier spend moves over, right?**

It doesn't. Project tags, in beta on Claude Enterprise plans, aren't retroactive: spend counts toward a tag only once the tag takes effect, and earlier spend in the project doesn't count toward it. A new tag takes about two hours to take effect, and usage during that window may stay under the previous tag or no tag.

Corrections work the same way. Changing a tag later leaves past spend alone, because usage stays under whatever tag the project had at the time. Add tags before work starts, allowing for those two hours.